**Which launch.json fields control where the preview points?**

I left the port out of my Claude Desktop preview config, and my server needs local HTTPS on 8443.

**Answer:** Three fields of a `.claude/launch.json` configuration entry matter. `port` is the port your server listens on, and it defaults to 3000 when omitted. `autoPort` is a boolean that controls how port conflicts are handled. `url` is the address the preview opens instead of `http://localhost:<port>`. For your case:

```json
{
  "name": "my-app",
  "runtimeExecutable": "npm",
  "runtimeArgs": ["run", "dev"],
  "port": 8443,
  "url": "https://localhost:8443"
}
```

A localhost `url` must be the server's origin alone, without a path or query, and its port must match `port`.